**Q: How do I describe an array column or a nested struct in a BigQuery table schema? I don't see an array type anywhere.**

Arrays are expressed through a field's mode, not through a separate type. In the BigQuery REST reference that ships with the bigquery-api skill (bigquery plugin, `anthropics/claude-tag-plugins`), each schema field has this shape:

```
{"name","type","mode":"NULLABLE"|"REQUIRED"|"REPEATED","description","fields":[...]}
```

The `mode` is one of `NULLABLE`, `REQUIRED` or `REPEATED`. An array is any type with `mode: "REPEATED"`, so a column holding a list of strings is type `STRING` in `REPEATED` mode. A struct is a field of type `RECORD`, and its members go in the nested `fields` list.